**Launcher is installed, but Claude Desktop on 3P still starts Claude Code directly. Is there a switch?**

There is. In Claude Desktop's configuration, set `claudeCodeProcessWrapperEnabled` to `true`. Until that key is on, Claude Desktop starts Claude Code for Code sessions on its own and your corporate launcher, the program your organization uses to start Claude Code, is not used.

Check one more place if the device's managed profile sets `bootstrapUrl`. In that case your bootstrap server has to return `claudeCodeProcessWrapperEnabled` as well, because a bootstrap response that omits the key turns the launcher off. Note that sessions on a Windows device, in WSL, or on a Windows SSH host start without a launcher regardless.